Mei's backfill job fetches part of a month of Claude costs, pauses overnight and fails with HTTP 410 when it resumes from its saved position. The job reads the legacy Claude Enterprise cost report, `GET /v1/organizations/analytics/cost_report` (Claude Enterprise plan, `read:analytics` scope), which pages with an opaque cursor. When `has_more` is true, she passes the `next_page` value as the `page` parameter and keeps the other parameters unchanged. When `has_more` is false, `next_page` is null and the job is done.

```bash
curl -G https://api.anthropic.com/v1/organizations/analytics/cost_report \
    -H "Authorization: Bearer $ANTHROPIC_API_KEY" \
    -d 'starting_at=2026-09-01T00:00:00Z' \
    -d "page=$NEXT_PAGE"
```

A cursor can expire after the underlying data refreshes, and the request then returns HTTP 410. Her job must drop the saved cursor and restart from the first page. New integrations should use `GET /v1/organizations/analytics/cost`.